Webhooks provide immediate updates from an API, according to Anthropic's article "How to integrate APIs seamlessly" (October 27, 2025), but they bring three requirements: webhook validation, idempotency handling (so a repeated delivery has no extra effect) and retry logic for failed deliveries. Polling, in which the client repeatedly calls the API to check for changes, has the opposite profile. It is simpler to implement, but it increases API calls and introduces latency.